**Q: Reviewing anthropics/commerce-agents. I read through `shopping_agent_runtime` and couldn't find the shopping agent's gates. Where are they?**

They live outside that package. The shopping agent's gates, which are fencing, provenance, caps and memory validation, are in the `shopping_agent` and `commerce_common` packages. The `shopping_agent_runtime` package, at `shopping-agent/runtime-messages-api`, is the turn loop on the Messages API: it streams the model, executes tool calls through `shopping_agent.executor`, and yields events for the host.

For an inventory of the gates, open `docs/safety.md`, which lists them. The repository's README also states that business rules, authorization and compliance belong to the deployment.